**Q: My MCP server requires login, and the basket IDs it returns are long and random. Is it fine to accept any call that presents a valid one?**

No. SEP-2567 (created 2026-03-11), the Model Context Protocol proposal that replaces sessions with explicit state handles, warns that a handle such as `basket_id` sits in the user's chat log and can be pasted anywhere, so it could become an unauthenticated capability. On an authenticated server the ID should be only a name, and the server should check `(id, auth_context)`, the ID together with the caller's authentication context, on every call. The proposal compares this to Google Doc IDs, which appear in URLs and browser history while access is controlled by an ACL (access control list) rather than by keeping the ID secret.